**I'm new to this, and all I get is "Claude Code process exited with code 1". How do I find out what actually broke?**

Open a terminal in the same project and start Claude Code directly. The failure usually reproduces there with its real error message. Then check the installation and configuration with `claude doctor`:

```text
claude
claude doctor
```

The program that launched Claude Code offers another route. In VS Code, follow the **Show logs** link shown with the error, which was labeled **View output logs** before extension v2.1.334. In an Agent SDK application, catch the error around your message loop. The exit code only tells you that the `claude` process exited with a non-zero code.